**Shadow mode in Inference hooks never blocks anything at all, yes? And does it include tool calls?**

Tool calls are included, and "never" has one exception. Shadow mode is the Claude Enterprise Inference hooks state in which your AI security server returns verdicts on live traffic and a deny blocks nothing.

When **Validate tool calls** is on, your server receives tool call frames, which carry the tool calls in Claude's responses, during shadow mode too. None of those tool calls is blocked. That switch works only while **Check prompts and tool calls** is on.

Files are the exception. With **Check files** (beta) on, a small number of files are refused even in shadow mode, for example when Anthropic is unable to read your organization's settings.